# Troubleshooting Zod schemas in MCP TypeScript SDK v2

Zod is the schema library that describes tool inputs in the TypeScript SDK for the Model Context Protocol (MCP). In v2, a schema is passed as `inputSchema` in the config object of `server.registerTool`, between the tool name and the async handler:

```typescript
server.registerTool(
  "example_greet",
  {
    title: "Greet",
    description: "Greet someone by name",
    inputSchema: z.object({ name: z.string().describe("Who to greet") }),
    annotations: { readOnlyHint: true }
  },
  async ({ name }) => ({ content: [{ type: "text", text: `Hello, ${name}!` }] })
);
```

The handler answers with `{ content: [{ type: "text", text: ... }] }`. The following problems are covered by the v2 guide in Anthropic's mcp-builder skill.

**The schema fails to type-check in `registerTool`.** Check the installed Zod version. Schemas from Zod 4.0–4.1 fail type-checking there, so `zod` has to be `^4.2.0` or later.

**The server runs, but the SDK logs a fallback warning.** `tsx` skips type-checking, so a server on Zod 4.0–4.1 can start anyway, and the SDK then logs that warning.

**Text such as "Who to greet" is missing from the advertised schema.** With Zod versions before 4.1.13, the SDK also drops `.describe()` text.

**The project still has `zod ^3` and `import { z } from "zod"`.** That is the v1 setup. SDK v2 does not support Zod 3 and uses `import * as z from "zod/v4"`. The guide rules out `zod/v3` too.

**The schema reads `inputSchema: { q: z.string() }`.** This is a v1 raw shape. The v2 form is `inputSchema: z.object({ q: z.string() })`.

Raw shapes and Zod 3 appear on the guide's list of things a v2 server must avoid. The same list names `@modelcontextprotocol/sdk/...` imports, hand-wired `StreamableHTTPServerTransport` instances, and a factory that returns one module-scope `McpServer` reused across HTTP requests.